"Which typefaces does Anthropic use, and what do I substitute if I don't have them?" asks a design student who is recreating the company's look for a class poster. The brand-guidelines skill in the GitHub repository anthropics/skills answers both parts. This skill, a file of instructions for styling work with Anthropic's look-and-feel, gives the brand typography as two fonts, each with a fallback, meaning a replacement used when the first choice is unavailable. Headings are set in Poppins, with Arial as the fallback. Body text is set in Lora, with Georgia as the fallback. The student therefore puts the poster's title in Poppins and its paragraphs in Lora, or uses Arial and Georgia in those same places. The skill notes that the fonts should be pre-installed for best results.